**Finding out what Claude did with the declared origins**

Kofi, a QA engineer at a design-tool startup, is testing an MCP App that should show the company's editor website inside Claude. The team declared the site's origin in `frameDomains`, yet the view (one rendered instance of the app's UI) opens without the editor. He wants to know whether Claude accepted the declaration.

Claude reports this in the browser's developer console on the Claude page, or, in a Claude app, in the console opened from the developer tools. Kofi looks for a line that begins with `[mcp-ext-apps-host]` and names `frameDomains`. In that line, Claude says what it did with the origins that the app declared.

On one test run, no such line appears. Kofi doesn't mark the origin as approved, because a console without that line is no evidence that Claude allowed the origin.